The context test in the audit step of Anthropic's single-agent-loop-kit asks whether a subagent reads far more than the main agent needs afterwards, such as logs, long documents or big search results. As a rough guide, tens of thousands of tokens per call qualifies the subagent for its own context, and a few thousand does not. Before settling on this, Claude asks whether the tool could simply return less by filtering, searching or paginating. If it could, the better plan is often `fold` (moving the subagent into the main agent) with a better tool, which goes to the owner as an open question.